**Spotting a key policy mismatch**

Finding a key policy mismatch on Claude Platform on AWS takes two documents: the policy given on the setup page for customer-managed encryption keys (CMEK), and the policy actually on your AWS KMS key. Compare them to see where they differ. The second one comes from the `aws kms get-key-policy` command, which is also useful for other CMEK troubleshooting on AWS KMS:

```bash
aws kms get-key-policy \
  --region <REGION> \
  --key-id <KEY_ARN> \
  --policy-name default
```